**Why is the budget `amount` in Claude Managed Agents quoted? Looks like a typo. Shouldn't money be a number like 1.25?**

The quotes are deliberate. In Claude Managed Agents (beta), the `amount` inside a session budget's `max_list_cost` is a string, which ensures that no floating-point rounding is ever applied to it. It also isn't expressed in dollars: the value is a whole number of US cents. A cap of $1.25 is written `"125"`, and a cap of $5 is written `"500"`.

```json
"max_list_cost": {"amount": "125", "currency": "USD"}
```

If your own configuration stores limits in dollars, convert to whole cents before building the string. Reading the field as dollars puts you off by a factor of 100: `"20"` is 20 cents, and $20 is `"2000"`.